After a cleanup, a developer's documentation bot can no longer be created. He had removed a tool entry he thought was unused but left the outside server it belonged to in the definition, and now the API refuses the request.

Claude Managed Agents (beta) checks Model Context Protocol (MCP) configuration in both directions. Every entry in `mcp_servers` must be referenced by an `mcp_toolset` in `tools`, and every `mcp_toolset` must reference a declared server. Definitions with unreferenced servers or dangling toolsets are rejected.

He can delete the leftover server or restore its toolset. A matched pair, as arguments to `client.beta.agents.create` in the Python SDK:

```python
mcp_servers=[
    {"type": "url", "name": "github", "url": "https://api.githubcopilot.com/mcp/"},
],
tools=[
    {"type": "mcp_toolset", "mcp_server_name": "github"},
],
```

The `mcp_server_name` value must match the server's `name`.